**Where the reading goes when work is delegated**

Ten long log files need analysis, and the agent in charge has to retain room to compare the results. With Claude Managed Agents (beta), it can assign each file to a subagent. Every subagent begins with an empty context window, all of them work at the same time in the shared container, and the agent in charge receives ten reports in place of ten raw files. This is how a multiagent session operates: one thread per delegated piece, with the coordinator seeing reports only.